**Q: I'm an Owner in a Claude for Government organization. I want to promote a teammate to Owner, but the Users page won't let me pick that role. Our group mappings make her a User. Is there a way around it?**

There is, but it takes a Primary Owner or a tenant administrator. Claude for Government release 2026.11.13.1 changed the **Users** page so that Owners can't choose **Owner** where group mappings would undo it. The same release added a way for a Primary Owner or tenant administrator to make a member an Owner when group mappings make that member a User, so ask one of them. When they make that change, the Compliance API's `user.role_changed` activity carries `owner_pinned: true`.